**The reasoning text clutters our support widget, though the answers themselves are good. Would disabling thinking clean that up?**

You don't need to go that far. When the only goal is keeping Claude's thinking text out of users' view, set `display` to `"omitted"`, which is one of the display values in the thinking configuration. That setting addresses visibility. Turning thinking off on the Messages API is a different change: Claude answers with no reasoning first, and quality drops on tasks with several steps, which puts the answers you like at risk. The two settings also don't combine in one object, because `thinking` takes no other field once `thinking.type` is `"disabled"` or `"between_tools"`.